Custom sampling settings are one thing to check before migrating from Claude Sonnet 4.6. Code that sets a value other than the default for `temperature`, `top_p`, or `top_k` gets a 400 error, a rejected request, from the newer Sonnet model. One non-default value among the three is enough. Anthropic documents this behavior for Claude Sonnet 5, model ID `claude-sonnet-5`.